**Q: New to agent security here. Why all the fuss about how agents log in to things?**

Because one stolen secret can reach far. Anthropic's "Zero Trust for AI Agents" guide makes protecting agent credentials Phase 6 of its agent implementation workflow. When agents share credentials or run under generic service accounts, one compromised credential gives attackers access to every system those agents can reach. A distinct identity per agent, backed by cryptographic authentication and hardware-rooted wherever possible, contains the blast radius (the extent of possible damage) of credential theft.

The guide also warns that static API keys, embedded credentials and shared service-account passwords are among the first things an attacker with model-assisted code analysis will find. It says to treat them as already compromised.